# Runbook: shrinking a `voyage-code-4` index, new vectors versus old ones

**Scope.** A coding agent built on Claude searches a repository using Voyage AI's `voyage-code-4`, the model recommended for code retrieval and agentic coding. Its embeddings (vectors representing code or text) default to 1024 floating-point dimensions. The examples use Python and the `voyageai` package, version 0.3.7 or later for an Atlas model API key.

**Know the two controls.** `output_dimension` requests fewer dimensions from models that support multiple output sizes. `output_dtype` reduces the precision of each value, which is called quantization, on models that support it. Left unset, `output_dtype` is `float`: 32-bit (4-byte) single-precision numbers with the highest precision and retrieval accuracy. Moving to 8-bit integers reduces storage, memory and costs by 4x, and 1-bit binary values reduce them by 32x.

**Procedure A, for text not yet embedded.** Pass `output_dimension=256` and the API returns short vectors.

**Procedure B, for vectors already stored.** `voyage-code-4` generates Matryoshka embeddings, which hold coarse-to-fine representations inside one vector. Keep the leading dimensions and normalize the result again.

```python
import numpy as np
import voyageai

vo = voyageai.Client()
embd = vo.embed(
    ["def add(a, b): return a + b", "class Stack: pass"],
    model="voyage-code-4",
    input_type="document",
).embeddings  # stands in for the stored 1024-dimension vectors

v = np.array(embd)[:, :256]
row_norms = np.linalg.norm(v, axis=1, keepdims=True)
if np.any(row_norms == 0):
    raise ValueError("Cannot normalize rows with a norm of zero.")
short = (v / row_norms).tolist()
```

**Stop condition.** The `ValueError` is raised when some truncated row has a norm of zero. The check sits before the division so that the code never divides by zero.